# Questions from a new admin: EFS on Claude Platform on AWS and Claude Models on Google Cloud

These answers are for an admin at an approved company that will offer Enterprise Frontier Safeguards (EFS) on Claude Platform on AWS or on Claude Models on Google Cloud (Anthropic managed).

**Do I have to apply for EFS access before anything else?**

No. An approved company skips the access request on both platforms. Two actions start the setup: you accept the terms, and then you contact your Anthropic account team.

**Where are the terms?**

They are reached through the Verification Portal. In the Claude Console, go to the Grants or Programs page at `https://platform.claude.com/settings/grants` and click **Open Verification Portal**. This step is done as an admin.

**Are the acceptance steps shared between AWS and Google Cloud?**

Each platform has its own set. Once the portal is open, follow the steps written for Claude Platform on AWS or those for Claude Models on Google Cloud (Anthropic managed), whichever you are setting up.

**Our own engineers want EFS too. Can I arrange that while I'm in the portal?**

The portal isn't the route for that. Using EFS for your own team's work happens in an internal organization, and on these platforms you contact your account team about it instead.

**How do I get the eligibility list?**

The eligibility list is a file that figures in onboarding customers to EFS, and you have two ways to obtain it. You can download it with the API from a Claude Platform organization, provided that organization is approved to offer EFS and has also accepted the EFS terms. Alternatively, your account team can send you the file.